Editing a skill that lives inside another skill's directory alters the outer skill's file set too, when both are served over the Model Context Protocol. The outer skill treats the inner one's files as its own supporting files, so the same file can show up under two entries. This follows from the completeness rule for `resources` arrays, which the Skills Extension (SEP-2640, Final status, created 2026-04-23) extends to nested skills.